For a throwaway demo of a podcast-notes agent, a developer wants a self-hosted Claude Managed Agents server on a fresh PostgreSQL database without managing an encryption key.

With `store.backend: postgres`, the setting `store.allow_unencrypted_credentials` (default `false`) permits this. At `true`, the server can start without `store.credentials_encryption_key`, and it then stores credentials in the database in plain text.

```yaml
store:
  allow_unencrypted_credentials: true
```

Some deployments need the key whatever this setting says: when the database has ever had one, when Docker Compose is used, when `git.allowed_hostnames` is set, or when OAuth credentials are stored without a secret manager. On Kubernetes, the Secret holding the server's keys must still contain a `CMA_STORE__CREDENTIALS_ENCRYPTION_KEY` entry, even an empty one.